**Fetching Claude Enterprise spend over time from the command line**

An organization on a Claude Enterprise plan that wants its USD cost over a date range should pick the endpoint by the age of the integration. Anything newly built belongs on `GET /v1/organizations/analytics/cost`, part of the Usage and Cost Analytics API. An existing integration may still use the older report, which this curl command requests with a `read:analytics` key:

```bash
curl -G https://api.anthropic.com/v1/organizations/analytics/cost_report \
    -H 'anthropic-version: 2026-10-21' \
    -H "Authorization: Bearer $ANTHROPIC_API_KEY" \
    -d 'starting_at=2026-09-01T00:00:00Z'
```

That older route is the Claude API's legacy Get Cost Over Time endpoint, `GET /v1/organizations/analytics/cost_report`.